Names like "caption-writer-v3-final" fill the dashboard of a stock-photo agency, because its developer appends a revision number by hand after each change to the assistant's instructions.

Claude Managed Agents (beta) keeps that number itself. An agent, the reusable configuration that sessions reference by ID, is versioned: `version` starts at 1 and increments each time an update changes the agent. The create response carries it together with the `id`, the `type` and timestamps, as in this excerpt:

```json
{
  "id": "agent_01HqR2k7vXbZ9mNpL3wYcT8f",
  "type": "agent",
  "version": 1,
  "created_at": "2026-04-03T18:24:10.412Z",
  "updated_at": "2026-04-03T18:24:10.412Z",
  "archived_at": null
}
```

In this example of a new agent, `archived_at` is `null`. The agency can keep `name` as a plain label such as "Caption Writer" and show `version` next to it.